A chart generator for school newsletters has Claude write image files, then assemble them. On long jobs that get interrupted and resumed, the files made in the first half have vanished by the second half.

The files were written by code execution, a server-side Claude API tool that runs in a sandboxed container. The interruption is `stop_reason: "pause_turn"`, returned when the server-side sampling loop reaches its iteration limit. If the resuming request omits the container ID, the turn runs in a new container, and files written before the pause are gone.

The fix in a manual Python loop is to pass the last `container.id` received, stored here as `container_id`:

```python
messages.append({"role": "assistant", "content": response.content})
response = client.messages.create(
    model="claude-opus-5-6", max_tokens=16000, messages=messages, tools=tools,
    container=container_id,
)
```

Send it on every later request, even after a response that has no `container`.